**Can I find out what each of my Claude Managed Agents agents costs?**

*We've got several agents running on Claude Managed Agents, and finance wants a figure for each one. Is that in the API? I'd also like to know what a null agent row would mean.*

Yes. Call the Claude API's beta Get Cost By Dimension endpoint with `agent_id` as a grouping dimension:

```http
GET /v1/organizations/analytics/cost?starting_at=2026-09-01T00:00:00Z&group_by[]=agent_id
anthropic-beta: analytics-usage-cost-2026-08-24
```

`group.agent_id` then names the Claude Managed Agents agent whose session incurred the usage. With this grouping, a null value marks usage outside a managed session, so that row belongs to no agent. The field is populated only when `agent_id` is in `group_by[]`. To limit the report to particular agents, add the `agent_ids[]` filter.